**When an invited person can't comment on a Claude artifact**

If someone you invited by email can't leave a comment, check two things: whether the artifact is a sheet, and whether it is also shared with "Anyone with the link." Either one blocks comments from invitees. Otherwise, commenting comes with "Commenter" or "Editor" access. Even then, invitees have no mentions and receive no comment emails, and only an invited Editor working in a doc can ask Claude in a comment. These rules belong to Claude's email invitation feature, in beta on Pro, Max, Ultra, Team, and Enterprise plans.